"Set account-wide data retention in a specific Region" is the heading in AWS's data retention guide that holds the request for changing the retention mode on Amazon Bedrock's `bedrock-mantle` endpoint. When you set up zero data retention (ZDR) for end customers, send that request with the mode `none`. Repeat it for each AWS region that you use, and only in accounts that have ZDR. The `bedrock-runtime` endpoint is configured separately with an AWS CLI command.